A Ruby invoice-summarizing service refers to nested SDK constants for message content. After moving to v2 of the Claude API Ruby SDK (API version `2026-10-21`), it can't resolve some of them, and the developer wonders whether the role constants went too.

The `Role` enum modules stay. Three other constants moved, and for content the replacement depends on whether the message is a system message:

| Removed | Use instead |
| --- | --- |
| `MessageParam::Content` | `MessageContentParam`, or `SystemMessageParam::Content` for a system message |
| `BetaMessageParam::Content` | `BetaMessageContentParam`, or `BetaSystemMessageParam::Content` for a system message |
| `BetaMessageParam::ClearAt` | `BetaSystemMessageParam::ClearAt` |

Names that begin with `Beta` live under `Anthropic::Beta`, and the rest under `Anthropic`. A full reference looks like `Anthropic::MessageContentParam` or `Anthropic::Beta::BetaSystemMessageParam::ClearAt`.